Before trimming output spend on the Claude API, identify which tokens are excessive. If the text shown to the user runs long, describe in the prompt exactly what form the answer should take and preferably include a sample. Overlong reasoning calls for a different control, and lowering `max_tokens` is the wrong one, because that cap truncates without the model knowing it exists. On models that expose it, reasoning length is adjusted with the effort parameter, `output_config.effort`.